Lead advisor, co-advisor and fairness opinion describe what part the bank plays in a transaction, while sell-side, buy-side, financing and restructuring describe what kind of transaction it is. These three roles and four deal types are the options listed for the Role and Deal type fields when a deal is set up with deal-tracker, a skill in the investment-banking plugin that Anthropic publishes in anthropics/financial-services on GitHub.